**Advisor and dynamic workflows in Claude Managed Agents: separate config locations, or the same one?**

Same one. Both live inside the agent's `multiagent` object, and each is switched on with `type: "enabled"`. The advisor is a model the session can consult mid-turn, so its entry also names a model:

```
advisor: {type: "enabled", model}
```

Dynamic workflows let the agent run many agents in phases as a background workflow run. Their entry carries the type:

```
workflows: {type: "enabled"}
```

In both cases the value is an object with a `type` field, and the visible difference is the advisor's `model`. Dynamic workflows need one more thing outside `multiagent`: a line in the system prompt that says when to start a run.